Before his annual checkup, Walter, a retired machinist, wants to walk in knowing the general state of his Function labs and which areas to raise first. His method so far has been printing the results and circling numbers with a pen.

The Function Health connector lets Claude work from a Function member's lab results; it is available to Claude Pro, Max, and Ultra users in the United States. With it enabled, Walter can get a health summary by typing:

```
Summarize my overall Function lab results
```

To decide where to focus, he follows with:

```
Which health categories are most out of range in my labs?
```

The first request gives him the broad view and the second narrows it. Claude is there to help him understand the results, not to diagnose or recommend treatment, so the decisions stay with his physician.